Claude Sonnet has Moderate token intensity in Claude Enterprise and is a fast option for lighter everyday tasks, writing, analysis, and Q&A. It can also serve as the default for groups doing high-volume, simpler work. Claude Haiku has Low token intensity. It is best for simple lookups, summaries, and fast responses, and it is recommended for high-volume, lightweight automation tasks.